A developer who wants working code for validating the issuer of an MCP authorization response has examples in two languages. For TypeScript, the change is `modelcontextprotocol/typescript-sdk` pull request #1957, and for Go it is `modelcontextprotocol/go-sdk` pull request #859. Each one checks the `iss` parameter against the issuer the client expected. These two pull requests are the reference implementations named by SEP-2468, the Model Context Protocol proposal created 2026-03-25.